A QA tester named Luis has to show his team what it looks like when a server replies to a subscription request but never confirms it. He was about to break a working server on purpose. The MCP Inspector repository already includes a test server config for this, which he starts from the repo root after building the test servers:

```bash
node test-servers/build/server-composable.js --config test-servers/configs/subscriptions-never-acknowledged-http.json
```

Luis adds the URL printed on stderr to the Inspector as a modern-era (2026-07-28) server. One click is not enough: this server acknowledges the first subscription and refuses every later listen. He therefore subscribes to one resource and then to a second. The second attempt trips the stream-status badge in the Subscriptions section to `Not acknowledged`, the state shown when `subscriptions/listen` gets a plain result and `notifications/subscriptions/acknowledged` never arrives.